One customer cut her team's weekly reporting time far more than most customers do, and a copywriter wants to lead an email with her story. He knows the number is true but unusual, and he is wondering whether the email needs a caveat.

The marketing-claims-review skill, in the product-legal plugin of Anthropic's claude-for-legal repository, treats this as a "results may vary" or atypical results situation. It is one of four fact patterns that the skill places inside an additional disclosure regime. When the results shown aren't representative, the skill tells Claude to research two things: whether a disclosure is required, and what form it has to take.

The skill does not presume that adding the phrase "results may vary" settles the matter. The answer comes from the currently operative requirements in the applicable jurisdictions, which Claude is told to verify as current. A lawyer then reviews the draft.